Wei has been asked to bring a helper to Anthropic's Python SDK that already exists for other programming languages. The other versions clean up through an explicit hook, which feels unnatural in Python, and she is unsure how closely to copy them.

CLAUDE.md in anthropics/anthropic-sdk-python tells contributors to try to match the TypeScript and Go SDKs on helper and option names, defaults, telemetry tags, model-visible strings and environment variables. Wei keeps those aligned where she can.

When parity and Python idiom conflict, idiom wins, and the guide's own example is choosing a context manager over a `close` hook. A contributor who departs from the other SDKs this way says so in the pull request. Code comments stay free of parity notes: remarks such as "matches the Go SDK" are not written there.